**TLS hostname and certificate for Claude apps gateway on AWS**

Claude apps gateway serves Claude Code clients over HTTPS, so its AWS example deployment requires a TLS hostname. Typically this is an internal DNS name in a Route 53 private hosted zone that points at the internal Application Load Balancer. The name also needs an ACM certificate. That certificate can be imported or can be issued by AWS Private CA. Both the hostname and the certificate should exist before you begin provisioning.